**Q: Individual runs for a GEO accession with sra_geo_fetch.py? And can I narrow them down?**

The `list` subcommand does this. `sra_geo_fetch.py` is a script in the nextflow-development skill of Anthropic's bio-research plugin, and `list` shows the individual runs belonging to a GEO study. To restrict the listing by data type, add the `--filter` option with a value such as "RNA-Seq:PAIRED":

```bash
python scripts/sra_geo_fetch.py list <GEO_ID>

# Filter by data type
python scripts/sra_geo_fetch.py list GSE110004 --filter "RNA-Seq:PAIRED"
```

The second command limits the runs of GSE110004 to paired-end RNA-Seq. Both belong to Step 2 of the skill's GEO/SRA workflow, reviewing sample groups.